**Briefing: how Task 1 research enters the final report**

In Anthropic's financial-services repository, the equity-research plugin's initiating-coverage skill produces company research in Task 1 and assembles the Word report in Task 5. Step 5 of Task 5 gives Claude a critical instruction about that research: "Use Task 1 research document almost verbatim. DO NOT rewrite." The stated reason is that the 6-8K words are already professional, substantive analysis. Three jobs remain: converting markdown to DOCX formatting, inserting charts from Task 4 inline, and making minor style adjustments so the text matches the rest of the report.

Nine parts of the research are reused verbatim, each with its own treatment:

- Company description, 800-1,200 words, with company overview charts
- Company history, 800-1,200 words, with a timeline chart
- Management bios, 1,000-1,400 words, with an org chart if one is available
- Products & services, 700-1,000 words, with product portfolio charts
- Customers & GTM (go-to-market), 500-700 words, with customer segmentation charts
- Industry overview, 800-1,200 words, with market size evolution charts
- Competitive landscape, 700-1,000 words, with competitive positioning charts
- TAM analysis, 500-700 words, with TAM sizing charts
- Risk assessment, 600-900 words, formatted as the Investment Thesis & Risks section

The transfer itself happens in Phase B of assembly, which accounts for 40-50% of the report. Claude opens `[Company]_Research_Document_[Date].md` with the Read tool, finds each part by its markdown header (`## Section Title`), and uses its DOCX skill to convert the text to Word and insert the actual image files. No manual copy/paste is required.